**How to establish per-system clocks during Claude for Manufacturing onboarding**

Part 1 of the time interview in the Claude for Manufacturing onboarding skill, set out in `time-config.md`, gives Claude a routine for learning how each system records time. The step matters because, in the file's words, a misaligned timestamp is "a hole that looks like a value": nothing errors, the data is present and well-formed but an hour off, and all downstream correlations inherit the mistake while looking reasonable.

1. **List every data source.** Include each one in the export folder and each live connector. The questions go to each of them separately, never once for the whole plant, because systems record time differently.
2. **Ask concretely.** A plant person will not have thought about this, so abstract questions do not help.
3. **Ask which timezone the system's timestamps use.** Offer the plant's local zone as the likely answer, but do not assume it. Historians and cloud systems are frequently UTC.
4. **Ignore the system's default setting.** That default reflects the zone in which the account was created, which is not necessarily where the data was recorded.
5. **Ask whether the timestamp carries its zone or is bare.** The practical test is to open one file and look for an offset or a zone suffix. A bare local time is called "naive" and cannot be safely compared with anything until its zone is declared.
6. **Record both answers for each data source.**

A naive data source is workable once its zone has been declared. A naive data source whose zone stays undeclared is a blocking gap.